`/reload-plugins` had to be run by hand in Claude Code versions before v2.1.268 whenever a plugin install didn't activate during the install itself. Such an install stayed pending until you typed the command in your session. From v2.1.268, when the `/plugin` install summary ends with `Run /reload-plugins to apply.`, Claude Code runs the reload for you or queues it until the streaming response finishes.